**Where should `inferenceIdpOidc` live if we already manage Claude Code with MDM?**

*I was about to drop a `managed-settings.json` next to our existing device-wide policy.*

Put it in the policy. The settings for company-account sign-in to an LLM gateway (Claude Code v2.1.347 or later) are deployed in a single place, either a managed settings file or a device-wide MDM policy. Once a device-wide MDM policy for Claude Code exists, it is the only place Claude Code reads `inferenceIdpOidc` from, so a copy in a separate file wouldn't be picked up. Organizations that use a policy helper follow one more rule: add the sign-in settings to whichever MDM policy or managed settings file names that helper.